A worker, in self-hosted Claude Managed Agents, is the process that polls a session's environment and runs tools such as `bash`. The session still produces replies when no worker is polling. At the first tool call that needs a worker, however, it waits and raises no error. The session moves on when a worker runs that call. Memory stores that fail to mount are a separate cause of a stalled session.